**For Claude Tag in Slack, I believe the closest level that sets something like on/off or the model is the one that wins. Does Anthropic's Terraform provider describe it that way?**

Yes. In the `anthropic_beta_claude_tag_slack_workspace` data source, four settings follow that rule: `settings.enabled` (whether Claude is on), `settings.environment_id`, `settings.guest_policy` and `settings.model`. For each of them, the nearest settings level that sets the value decides it. A settings level is a place a value can come from, and the `sources` block reports which one applied.

The rule does not cover every setting. `settings.instructions` joins text from all levels that set it, and `settings.reply_mode` is stored only by a channel.